# Five mistaken beliefs about the streaming tool runner in TypeScript

Each belief concerns `client.beta.messages.toolRunner` with `stream: true` in Anthropic's `@anthropic-ai/sdk`. This beta helper runs Claude's tool calls in a loop and yields one message stream per turn.

**"Tool arguments show up as text deltas."** They have their own delta type. Inside a `content_block_delta` event, `text_delta` carries answer text in `event.delta.text`, while `input_json_delta` carries argument fragments in `event.delta.partial_json`. The fragments come immediately for tools marked `eager_input_streaming: true`.

**"Bad tool input always fails the same way."** With eager input streaming, the SDK parses the input when the tool's block closes. If it parses but fails the `betaZodTool` Zod schema, `run()` is never called. If the JSON cannot be parsed at all, the iteration rejects, which is why the `for await` loops sit inside `try`/`catch`. A `betaTool()` JSON-Schema tool gets no runtime validation, so it must check input inside `run`.

**"The retry cap is a budget for the whole session."** The cap is on failures in a row. The `attempt` counter returns to 0 each time a turn's `finalMessage()` resolves, and the retry loop ends with `break` when the runner completes cleanly.

**"`end_turn` is always harmless."** A message that ends with `end_turn` yet contains a `tool_use` block may, after a fallback, be holding the refused model's call. Leave the loop with `break` and run nothing. Do the same for `refusal`, which can cut a `tool_use` off partway through its input.

**"`schema_enforcement_failed` only matters when a tool was called."** This stop reason means the output never matched the schema. Raise it as an error that is not retried, tool call or no tool call. The check is written with a cast:

```typescript
class TruncatedToolInput extends Error {}

if ((message.stop_reason as string) === "schema_enforcement_failed") {
  throw new TruncatedToolInput("output never matched the schema");
}
```